**Q: Shared Claude Code cloud environment, Limited access, unified HIPAA configuration applied. Does "Allow package managers" give us the usual default allowlist?**

No, it gives a narrower set. In a shared environment set to **Limited** with the unified HIPAA configuration applied, checking **Allow package managers** allows the npm, Yarn, PyPI, and crates.io registries and a few other hosts, such as Ubuntu's package archives and `raw.githubusercontent.com`. Sessions don't get the whole default allowlist, which is the list of package registries, GitHub, and cloud SDKs that **Limited** normally opens.

For any other host, an Owner adds its exact name in the **Allowed domains** field, for example `registry.example.com`. The Owner can use the checkbox alone, the list alone, or both together, and then saves the environment.